# Test plan for a Python client that deletes chats via the Compliance API

The function under test calls Delete chat, one of four delete endpoints for chats, files, project documents and projects that the Compliance API offers Claude Enterprise organizations. A real call permanently removes the chat, so these tests use mocked HTTP responses. Live runs need explicit authorization.

```python
import requests

def delete_chat(chat_id, key):
    resp = requests.delete(
        f"https://api.anthropic.com/v1/compliance/apps/chats/{chat_id}",
        headers={"x-api-key": key, "anthropic-version": "2026-10-21"},
    )
    resp.raise_for_status()
    body = resp.json()
    if body.get("type") != "claude_chat_deleted":
        raise RuntimeError(f"delete not confirmed: {body}")
    return body["id"]
```

| Case | Setup | Expected result |
| --- | --- | --- |
| Confirmed delete | Mock returns `{"id": "claude_chat_01H5CWunD7RpVJ5bHa8RCkja", "type": "claude_chat_deleted"}` | The function returns the ID |
| Unexpected envelope | Mock returns any other `type` | The function raises |
| Rejected request | Mock returns an HTTP error status | The function raises |

**Why the `type` case matters.** The confirmation envelope holds an `id` and a `type` discriminator, and `type` should be checked before the delete counts as confirmed. If this function is later generalized, don't reuse `claude_chat_deleted` for files, documents or projects. Take each value from that endpoint's response schema.

**Why the rejection case matters.** A Compliance Access Key with only `read:compliance_user_data` can list chats but can't delete them. Delete chat, Delete file, Delete project document and Delete project each need `delete:compliance_user_data`, which is granted separately when the key is created.

**Fixtures for downstream code.** After a confirmed delete, mocked list responses should omit the chat, because the real API stops listing it and offers no way to restore it. The chat's messages and the files attached to them are deleted in the same call, so fixtures shouldn't keep serving them.